**Q: Android Meeting SDK, Zoom plugin. How does the app identify the meeting, and where do I get that value?**

Use `ZOOM_MEETING_NUMBER`. In the Android Meeting SDK reference of the Zoom plugin, found in the partner-built folder of Anthropic's knowledge-work-plugins repository, this environment variable is the meeting identifier. It is required both to join a meeting and to start one. The reference lists three places to obtain the number: the Zoom invite, the web portal, or the Meetings API. The identifier is distinct from the meeting passcode, which has its own variable, `ZOOM_MEETING_PASSWORD`, and is only conditionally required.